**Sizing a status line and keeping Claude's context**

A fixed-width status line tuned for two sentences can break, because the text Claude Opus 5.6 exposes before a tool call is only normally that short and code should not count on its length. What the application reads is a summary of a fuller note. Claude regains the full note whenever the block is included in a subsequent Claude API request. The block in question is a progress update, a beta `thinking` block written between tool calls.